A spreadsheet add-on that explains formulas has a changelog line reading "picks up Anthropic's model improvements automatically." The developer who wrote it has sent `claude-opus-4-7` in every Claude API request since launch and has never touched that value.

The line should come out. Anthropic leaves both the weights and the configuration of an existing Claude model ID as they are. An updated version, when there is one, is released under a new model ID.

Getting a newer model is thus a deliberate edit: replacing `claude-opus-4-7` with another ID, such as `claude-opus-4-8`. Until then the add-on keeps calling the Claude Opus 4.7 snapshot.

Fixed weights do not freeze everything around the model. Serving infrastructure, including the request router, safety classifiers and sampling logic, can change and occasionally cause minor differences in behavior on an unchanged ID.